At a bike-rental startup, Nadia notices that her order-lookup agent's output is what her returns agent starts from, by way of a summary that drops details.

The audit in Anthropic's single-agent-loop-kit has a verdict for this, `merge:<other>`. It applies when two subagents chain on each other's output, read the same data, or run together in most traces. Both inventory rows get the verdict, each naming the other.

The kit calls a merge cheap and fairly safe because the main agent changes least, with one entry in its list instead of two. It also removes a handoff and the summary lost in it. A merge pair is ranked by the busier of the two. If both of Nadia's subagents are thin, the plan can fold the pair into the main agent in one change instead of merging first.